The admin consent screen for the remote Microsoft 365 connector in Claude Desktop on 3P lists write permissions, such as `Mail.Send` and `Files.ReadWrite.All`, together with the read permissions. Selecting **Accept** approves the entire list for every user in the Entra tenant, so write actions become available to everyone who uses the remote connector. An administrator who wants a read-only connector, or write actions for specific users only, accepts first and then revokes the write scopes before deploying the Claude Desktop configuration.